Sending a supplier the wrong revision of a part is the classic, expensive mistake that the claude-for-manufacturing plugin's `supplier-quote-request` skill exists to prevent. It compares the document library with the ERP item master and treats a revision mismatch as a hard stop. When a supplier-caused flag from `root-cause-capa` arrives without a revision, the comparison cannot clear, and the skill blocks instead of continuing with a caveat. This is why the flag's contract makes `part_revision` required for sourcing, although the field is nullable elsewhere.